**Budget nearly spent, or a case that looks wrong**

Midway through tuning a Claude-powered app, an agent might find the budget almost used up, or believe that one eval case should be dropped. Neither is the agent's decision: altering the budget or the eval set means returning to the user beforehand. The agent might also wonder why a held-out test case failed, yet only transcripts from the train split may ever be read. These are the two rules that eval hill-climbing treats as non-negotiable from the first round to the last.